New keys on Claude's certificates leave most clients working as they are, but two checks are due now for software that connects to `api.anthropic.com`, `platform.claude.com`, or `claude.ai`. First, verify that the client or proxy can handle P-384, the key type those certificates are switching to. Second, search the configuration for anything that ties the connection to a particular leaf or intermediate certificate, and take it out. Those settings are certificate pins.